Code that consumes Claude's output often expects named fields in JSON, and a sentence that merely mentions the right values does not meet that need. Guaranteed-shape output is one of the cases where tool use in the Claude API fits. The developer describes the required fields when defining a tool, and Claude delivers the information as a JSON object in that form. The piece that enforces the shape is the tool schema.